**`response.content` can mix text and tool calls**

`response.content` in the Anthropic Python SDK is an array of content blocks. When a Claude Messages API response has `stop_reason: "tool_use"`, that array contains a `tool_use` block (Claude's tool call) alongside any text, and text blocks might come first. The block's position is therefore not guaranteed, so select it by type:

```python
tool_use = next(block for block in response.content if block.type == "tool_use")
print(f"Tool: {tool_use.name}")
```